**`"disabled"` and `"between_tools"` exclude the mismatch setting**

`"disabled"` and `"between_tools"` are the two cases in which thinking is off on the Claude API. Neither can be combined with `thinking.block_binding.prefix_mismatch_behavior`, the beta setting (header `thinking-binding-controls-2026-08-01`) that chooses between rejecting a request and dropping thinking blocks that fail the prefix check on `system`, `tools`, and earlier messages. A request that has thinking off and still sends the setting gets a 400 error. No model is exempt from this rule.